Testing a smart-building MCP integration, an engineer finds two problems. Fresh agent tokens are occasionally refused as issued in the future, and posting the same token twice yields two access tokens.

Both relate to how the OAuth server verifies workload authorization grants, the short-lived JWTs sent for agents in Claude Managed Agents (beta, available by request).

**Time:** the current time must fall between `nbf` (not-before) and `exp` (expiry). A server that also checks `iat`, the signing time, should tolerate a few seconds of clock skew. A strict `iat` comparison can produce the first symptom.

**Replay:** `jti` is the grant's unique ID. Before issuing a token, the server confirms that it has not previously accepted a grant carrying the same `jti`. The engineer records accepted values and rejects repeats.